**Self-check exercises: sizing servers that run dynamic workflows**

*Background.* On self-hosted Claude Managed Agents, dynamic workflows (beta, on by default) let an agent write a script that starts many agents and combines their results. Each background execution of such a script is a workflow run. In every exercise, `scheduler.max_concurrent_turns` has its default value, which allows up to 128 workflow agents at once per server.

**Exercise 1.** Team A's runs peak at about 15 simultaneous workflow agents. Team B's runs reach 120 on most days. Which team meets the condition for the recommended larger size?

*Answer.* Team B. The condition is that runs frequently approach the per-server maximum of 128 workflow agents, and 15 is far from it. Each of Team B's servers should have 4 vCPUs and 8 GiB of memory.

**Exercise 2.** Team B deploys on Kubernetes. Name the file, the block and the keys that it edits.

*Answer.* It edits the server values file. Inside the `server.resources` block, `requests.cpu` carries the CPU amount and `limits.memory` carries the memory amount.

**Exercise 3.** Team B then starts using the Files API. Which key changes, and to what amount?

*Answer.* Only `limits.memory` changes. The Files API calls for 1 GiB more, so the value goes from 8 GiB to 9 GiB.

**Exercise 4.** Team C has the same load as Team B, without the Files API, but runs Docker Compose. An engineer goes looking for `server.resources`. What should you tell them?

*Answer.* That block is the Kubernetes method. With Docker Compose, the capacity comes from sizing the host, which here means providing the server with 4 vCPUs and 8 GiB of memory.